**Caching is enabled, but nothing is ever served from the cache**

A TypeScript service sets `cache_control` and sends what should be the same prefix many times to the Claude API, yet `response.usage.cache_read_input_tokens` never rises above zero. Something in the prefix differs on each call. The system prompt may contain a UUID or the current time, keys may be ordered differently from run to run, or the list of tools may change. The line below shows one such silent invalidator:

```typescript
system: `You are an expert on this large document... ${Date.now()}`,
```